`dispatcher.retentionDays` is the sandbox values setting that controls idle cleanup in a Kubernetes deployment of self-hosted Claude Managed Agents. Idle cleanup deletes a session's `/workspace` files after a set idle time, and it has to be off for a rollback to an earlier release. First write down any value that the new release's sandbox values files give this setting. Then change it to `0` in each file that sets it, both old and new.